Public leaderboard scores look impressive, but an engineering manager suspects they will not predict how a model handles her company's own code. JetBrains faces the same doubt and answers it with a big evaluation pipeline built on large eval sets drawn from private repositories, including its monorepo, the single repository that holds many projects. Vladislav Tankov, JetBrains's CTO, explained the reasoning to Anthropic in August 2026: some models are tuned to score well on public benchmarks and then fall down on actual tasks. JetBrains looks closely at whether a model lives up to its benchmark scores on real work, and Tankov said a private repository makes that a lot easier to check.